# Troubleshooting: The Agent Doesn't See a Repository Skill

**Applies to:** Claude Managed Agents (beta `managed-agents-2026-04-01`) sessions expected to load skills, meaning directories with a `SKILL.md` file of agent instructions, from a GitHub repository mounted with the `github_repository` resource.

**Symptom:** A skill exists in the repository, but the agent shows no awareness of it or works from an older copy.

**Check 1: Is the sandbox self-hosted?** Repository skills load in cloud sandboxes only. Self-hosted sandboxes lack support for `github_repository` resources.

**Check 2: Was the repository added after the session began?** A repository attached to a session that is already running is not scanned for `.claude/skills`. Start a new session that mounts it.

**Check 3: Was the skill pushed mid-session?** The scan happens a single time, at session start. Later commits are not picked up, and only a new session gets the updated skills.

**Check 4: Is the skill on the checked-out state?** The scan reads the branch or commit named in the resource's `checkout`. Without one, it reads the default branch. A skill that exists only on some other branch is absent from that state.

**Check 5: Is the path right?** The expected place is `.claude/skills/<skill-name>/` at the repository root. A `SKILL.md` placed directly in `.claude/skills/` fails, a deeper path such as `.claude/skills/tools/code-review/SKILL.md` fails, and a `skills/` folder outside `.claude` fails too.

**Check 6: Is it inside a package?** A `.claude/skills` folder under a package subdirectory isn't discovered at startup. The agent may still come across those skills while reading files in that part of the tree. Move them to the root directory to have them discovered.